**Reading a successful update of default Claude Code managed settings**

After a Claude Enterprise organization writes its default Claude Code managed settings with the beta endpoint `POST /v1/organizations/claude_code/managed_settings/rbac_group_default`, the sample 200 body contains three fields. They are a `settings` object, an `updated_at` timestamp, and a `type` string reading `"claude_code_rbac_group_default_managed_settings"`. The Claude API calls this return type `BetaClaudeCodeRBACGroupDefaultManagedSettings`.

```json
{"settings": {"foo": "bar"}, "type": "claude_code_rbac_group_default_managed_settings", "updated_at": "2019-12-27T18:11:19.117Z"}
```